**Q: Binder Gauntlet reports a "largest hydrophobic surface region". That's a clustered surface patch, yes?**

A: No, the Binder Gauntlet back-tests page says it is not a clustered patch. A "surface region" is a neighbourhood sum. Take each exposed residue of a class, such as hydrophobic, positive or negative. Add up the accessible surface of all exposed residues of that same class whose Cβ lies within 10 Å of it. The reported value is the maximum of that sum over residues. The page describes this as a residue-level analogue of the spatial-aggregation-propensity neighbourhood sum. "Exposed" here means relative accessibility ≥ 0.20 in the binder alone, and the result is reported in Å².